**Short on time: sample Swift for walking a transcript and telling Claude's web searches apart from ordinary text?**

In Claude for Foundation Models (beta, OS 27 betas), each server tool call occupies an empty text segment inside a `Transcript.Response` entry. Test every segment with the entry's `claudeServerToolActivity(for:)` method, which returns a `ClaudeServerToolActivity` for a server tool call and `nil` for anything else:

```swift
for case .response(let entry) in session.transcript {
  for segment in entry.segments {
    if let activity = entry.claudeServerToolActivity(for: segment) {
      if case .webSearch(let search) = activity.content { print("Searched for \(search.query)") }
    } else if case .text(let text) = segment {
      print(text.content)
    }
  }
}
```

Matching `.webSearch` on `activity.content` exposes `search.query`. Checking for an activity first keeps those empty segments out of the text branch.